A reviewer deciding which regulatory citation to check first in Anthropic's Regulatory Counsel plugin (regulatory-legal) can go by the label attached to it. A citation marked `[web search — verify]` has a `verify` tag, which the plugin associates with higher fabrication risk and puts at the front of the checking order; one marked `[Federal Register]` shows a different origin. These labels recording where a citation came from are called source tags. They arrive from upstream, and the gap-surfacer skill forbids removing them when gaps are surfaced.